# Design note: why a Linked billing app needs more than its client ID

An OAuth app for Linked billing (beta on the Claude API) receives a client ID of the form `clid_...`, visible at the top of its page in the Claude Console. Each call to Anthropic's authorization server, `auth.claude.com`, includes it, as does the redirect that sends a customer to approve the app. Since the value is public, it names the app without proving who sent the request.

Proof comes from a client assertion. This is a short-lived JWT that your own identity provider issues to your back end, and the back end sends it to show that the request originates from your app. The back end's identity rests on Workload Identity Federation with short-lived tokens. When your provider isn't one of the listed identity providers, you can register any OpenID Connect provider as a federation issuer.

Two settings limit how far this trust extends.

**Which tokens count.** The authorization server accepts every token from the app's identity provider that fits the configured **Subject pattern** or claim conditions. A loose pattern can therefore admit tokens issued to workloads other than your back end. Write the match as tightly as the back end permits.

**How long a token works.** Someone who intercepts a client assertion can present it until it expires. Issue assertions with a brief lifetime that stays inside the issuer's maximum lifetime, which defaults to 1 hour.